**Permission policies `always_ask` and `auto`: when each yields `"ask"`**

`always_ask` is a permission policy in Claude Managed Agents (beta header `anthropic-beta: managed-agents-2026-04-01`) under which a tool call is marked `"evaluated_permission": "ask"` and paused for the client's answer. `auto` is a second policy, and it produces the same mark whenever it reaches no determination about a call. An agent created over raw HTTP with this toolset setting can therefore still pause:

```json
{
  "type": "agent_toolset_20260401",
  "default_config": { "permission_policy": { "type": "auto" } }
}
```

Client code for such an agent needs a way to send `user.tool_confirmation` events.